**Handling native resources and errors in Zoom Video SDK Windows apps**

Native handlers need tracking so that every one gets cleaned up, and a review of the Zoom Video SDK Windows samples found a `RemoteVideoHandler` memory leak in the C++/CLI Wrapper. That review also found `IDisposable` missing from the WinForms and WPF samples; implementing it with a destructor/finalizer is required, as is a try/catch around all SDK calls. These three requirements appear in the production checklist of the Zoom plugin's Video SDK Windows guide.